**Q: I'm writing my first plan with the html-plan plugin and want to show who originally asked for the change. Is there a block for that, or do I just summarize the request in a paragraph?**

There is a block for it: `doc-quote`. In the html-plan skill (from the html-plan plugin in the GitHub repository anthropics/claude-plugins-community), `doc-quote` shows who asked for a change in that person's own words. Attributes such as `via`, `from`, `at` and `href` record the channel, the person, the date and a link:

```html
<doc-quote via="github" from="dana" at="2026-03-02" href="https://…">…</doc-quote>
```

Do not summarize. The skill's blocks reference says "Quote, do not paraphrase." When a request runs long, cut it down with `…` and keep the remaining words as the person wrote them.